PlaceCall does more than dial a number that the user supplies. The plugin, which is listed in the Claude marketplace and makes AI phone calls to US businesses, can also suggest businesses to call for a user's request. Each suggested business comes with a phone number and a ready-to-use brief for the call.